**Q: Claude Code: how do I fork the conversation I'm in right now? Is a name required?**

Run `/branch` at the prompt of the active Claude Code session. It copies the conversation so far, switches you into the copy, and leaves the original session intact. The name is optional and goes right after the command:

```text
/branch try-streaming-approach
```

When you run `/branch` with no name, Claude Code names the new branch after the first prompt in the conversation. A descriptive name makes the branch easier to find later in the session picker, the list of saved sessions that `/resume` opens, where a branch has its own session ID and its own row.